"Deployed to staging" showed up first and the release note came second, so Mei suspected her message had been ignored during the deploy. She builds a language-learning app and was trying a sample that asks an agent for both jobs at once.

The sample is the Python tutorial client for async tools in Claude Managed Agents (beta, header `managed-agents-2026-04-01`), which messages a `claude-opus-5-6` agent while a custom tool runs in the background. Its fake deploy sleeps for only 2 seconds and can finish before the agent writes the draft. A 60-second sleep gives the draft time to arrive first:

```python
def run_deploy(tool_input: dict[str, object]) -> str:
    time.sleep(60)
    if "branch" not in tool_input:
        raise ValueError("branch is required")
    return "Deployed to staging."
```

Mei also needs a new session for the rerun, with its `sesn_` ID placed in `session_id`. Wording and order still vary from run to run.